Rafael writes a small script that generates CSS classes for his scheduling tool, looping one list of variant names over every color family. Three of the generated names, including `color-ring-disabled`, match nothing that Claude provides.

His tool is an MCP App, an interactive interface shown within a Claude conversation, and it gets color tokens from the host client as CSS custom properties. The ring family is shorter than the others. It has seven tokens:

- `color-ring-primary`
- `color-ring-secondary`
- `color-ring-inverse`
- `color-ring-info`
- `color-ring-danger`
- `color-ring-success`
- `color-ring-warning`

Background, text, and border tokens each have `tertiary`, `ghost`, and `disabled` variants, but ring tokens do not. Rafael should give rings their own list of seven variants in the script and drop `color-ring-tertiary`, `color-ring-ghost`, and `color-ring-disabled`. Like the other color tokens, ring tokens adapt automatically to light and dark mode: `color-ring-primary` is `#141413 (70%)` in light mode and `#FAF9F5 (70%)` in dark mode.